`getSharePrivilege()` and `isShareLocked()` are the two checks that the Zoom plugin's Video SDK for Web example runs before it calls `startShareScreen`. A privilege value of 0 is treated as the host having disabled sharing, and the example throws an error. A true result from `isShareLocked()` means the host has locked sharing, which also causes an error to be thrown.

```javascript
const privilege = this.stream.getSharePrivilege();
if (privilege === 0) {
  throw new Error('Sharing not allowed - host has disabled it');
}
if (this.stream.isShareLocked()) {
  throw new Error('Sharing is locked by host');
}
```